Typed text turns into a running command if the focused window happens to be a terminal, a run dialog or a launcher. A model operating a desktop through the computer toolset of the Anthropic Python SDK (`computer_toolset_20260801`, beta) can therefore execute commands simply by using the `type` tool at such a moment. This is a reason to put typing behind an approval function that is consulted ahead of every call and approves only by returning `True`. The toolset's constructor takes that function as `confirm`.